**Q: When my Claude agent keeps hitting the same error, does it need to write up a summary of the problem for the advisor?**

No summary is involved. In Anthropic's suggested timing prompt for the advisor tool (beta, Messages API type `advisor_20260301`), the executor model is told that `advisor()` "takes NO parameters." The task, the tool calls made so far and their results are forwarded automatically to the stronger advisor model.

Your situation is one that the prompt names explicitly. It tells the executor to call when stuck, and it defines that as errors recurring, an approach not converging, or results that don't fit. It also lists the moment when the executor is considering a change of approach. These triggers sit alongside the call before substantive work and the call when the task appears complete.